**Briefing: the role of `agent-overview.html` in launch-your-agent**

`agent-overview.html` is the spec-sheet page that Anthropic's launch-your-agent Claude Code skill produces for an agent built on Claude Managed Agents. It appears at four points in the process.

*On approval.* As soon as the founder approves the design brief, Claude is instructed to generate the page and open it. The purpose is to give the founder something to look at while the build sheet and the remaining files are still being emitted.

*During the first run.* With the v0 session under way, Claude edits the page in place. The status pill switches to live, the IDs of created objects are dropped in as Console links, and a row is appended to the run log. Two other jobs share this waiting period: drafting NEXT-DIRECTIONS, the plan for later versions, and seeding the memory store if the design included one.

*At the close.* The skill finishes by invoking `/wrap-up`, and the overview page is reopened there. The same command delivers a primitives recap table, the run log, 1–2 extensions tailored to the founder and a hygiene sweep.

*After the build.* For founders who want an internal surface, the page doubles as a minimal spec/status view. A richer generated interface is a separate offer, made as a tailored extension when it suits the need and built by Claude Code in a follow-up session. Its possible forms are graphical output, a results viewer over the Files/Sessions API, or a means of interacting with the agent.